Cache diagnostics never blocks a Claude Messages API request and never causes one to fail. The feature, which compares a request with a previous one to explain prompt cache misses, works on a best-effort basis. When it cannot supply information, the response says so in one of two ways. A `cache_miss_reason` with the type `unavailable` means diagnostic information was not available. The value below means the comparison was still running:

```json
"diagnostics": {"cache_miss_reason": null}
```